**I granted `s3:GetObject` on `transcripts/`. Is that the whole read policy?**

*Setting up an analyst on our Enterprise Frontier Safeguards bucket. Figured GetObject was enough.*

It's only part of it. Reading Transcripts and Safety Cases from a customer-owned S3 bucket for EFS (in beta) takes three grants:

* `s3:GetObject` under `transcripts/`, `review-cases/`, `review-responses/`, `review-summaries/`, and `review-notices/`
* `s3:ListBucket` on the bucket, with an `s3:prefix` condition that confines it to those prefixes
* `kms:Decrypt` on the bucket's key

If the analyst also has to open earlier versions of a file, add `s3:GetObjectVersion` and `s3:ListBucketVersions` with the same prefix limits. All of this goes in your own users' IAM policies, and no other prefix should get S3 access.